**`mcp_server_url` comparison, with examples**

`mcp_server_url` on a Claude Managed Agents vault credential is compared with an MCP (Model Context Protocol) server's URL after normalization. Scheme and host are lowercased; default ports and trailing slashes are stripped. Against a server at `https://mcp.linear.app/mcp`:

- `https://MCP.Linear.app/mcp` matches (host casing).
- `https://mcp.linear.app:443/mcp` matches (explicit default port).
- `https://mcp.linear.app/mcp/` matches (trailing slash).
- `https://mcp.linear.app:8443/mcp` does not match (non-default port).

A different path or a different subdomain also breaks the match.